"Sponsor" has a stated definition in `FDA-Clinical-Protocol-Template.md`, the protocol template in the clinical-trial-protocol skill of Anthropic's anthropics/healthcare repository. It means an individual or organization "who takes responsibility for and initiates a clinical investigation." The organizations that the template names are a pharmaceutical or medical device company, a governmental agency, an academic institution, a private organization, or another organization. The definition appears on the title page, under the field for the sponsor's name.